Claude Desktop can read financial documents directly from a folder on the user's computer. When tax returns, account statements and similar files are already stored on that machine, the user does not need to upload each one individually before asking Claude to analyze a financial plan.